**Worked Example: One Claude Enterprise In-App Survey, From Setup to Export**

Suppose an admin at a company on Claude Enterprise wants to hear from the team about how Claude is helping. The admin uses in-app surveys, a generally available feature that shows members a short card of questions while they work.

The admin's choices come first. She rewords one of the questions and removes another, since admins can change or remove questions. She then chooses who gets the survey, when it runs, and where it appears.

What each member sees depends on how that person is using Claude, because the card waits for a natural break in the work. A colleague who is talking with Claude in chat sees the card after a reply. A second colleague working in Cowork meets it between tasks. A developer in Claude Code gets it after Claude finishes responding.

Results reach the admin along the way, as responses appear as they arrive. When she wants the answers in a file, she exports them as a CSV, a file of comma-separated values. The export includes each person's email, so she can see which colleague gave which response.